**Copying vulnerabilities into the team's tracker by hand**

Each morning Rosa, a DevOps engineer, opens the security dashboard, copies new findings, and pastes them into the tracker where her developers actually work. She'd like to stop.

Claude Security, a beta feature of Claude.ai for Claude Enterprise accounts, offers three ways to export findings into an organization's own tracking and notification systems:

- **Claude Security API:** create a personal access token in Claude Security settings, then pull findings into ticketing, vulnerability management, and reporting tools and resolve them from there.
- **Claude Security connector:** engineers pull up a finding in Claude or Claude Code, fix it, and resolve it in one session.
- **Webhooks:** create them in Claude Security settings to push new-finding events in real time to tools like Slack or Jira.

The API can fill Rosa's tracker, and webhooks can alert her team.